**How earlier MCP groups fit the formal model**

Before Model Context Protocol (MCP) groups were formally defined, two systems existed: informal Community Working Groups in the CWG Discord, and Steering Committee Working Groups. Experience with both shaped the formal design, and W3C's similar notions of Working Groups and Interest Groups served as precedent. The older groups had a clear migration path, since each only needed to be classed as "working" or "interest" and could keep whatever was functioning in its structure. That design is SEP-1302, dated 2025-08-05, a Final proposal that leaves out later changes.